# A developer's day after updating to Claude Code 2.1.274

**Morning: installing a plugin.** A developer adds a plugin whose repository stores some files in Git LFS. The clone contains pointer files, because 2.1.274 stopped plugin and marketplace clones from downloading LFS content. He runs this in the checkout to fetch the files:

```bash
git lfs pull
```

**Late morning: setting up VS Code.** The extension's Customize menu has two new entries. Under Memory he sees the auto-memory toggles, the saved memories and the memory folders. Under Instructions he edits the CLAUDE.md files. He also finds `claudeCode.lockEditorGroups`, the setting for stopping Claude from locking the editor groups it opens in.

**Midday: a window reload.** The window reloads while Claude is partway through a step, and the extension continues that step afterward. The "Claude Code: Continue After Reload" setting would turn this off.

**Afternoon: reviewing the change.** He runs `/code-review`. In 2.1.274 the command stopped spawning many review subagents for any model without tuned settings of its own and uses leaner inline review prompts for those models.

**End of day: checking status.** In `/status`, the GitHub line now reads "Cloud sessions". The same vocabulary appears in messages from `/web-setup`, `/ultrareview` and teleport, where "cloud session" replaced the earlier phrase "Claude Code on the web".